Three questions about pull requests map to three charts in the Claude Code analytics dashboard on Team and Enterprise plans. Daily merged PRs relative to daily active users are answered by "Total PRs per user". How each day's Claude Code PRs compare with "All PRs" is answered by "PRs with Claude Code". Which 10 users have the highest "All PRs" count, and what percentage of their PRs were made with Claude Code, is answered by "Leaderboard". All three require the public beta contribution metrics to be enabled.